So that Claude Code could keep up at every step of the company's growth, Base44's architecture was kept boring on purpose. That account comes from the description of "From one person to 80: Scaling a hypergrowth engineering org with Claude Code", a session at Code w/ Claude 2026. The principle credited with holding the architecture to that intentionally boring form is called "elegant simplicity".